**Can somebody map out what lives inside the `multiagent_20261001` block in Claude Managed Agents? I keep losing track of which switch does what.**

There are three members, and each has its own default when you create the agent:

- `workflows` controls dynamic workflows, the background programs that run many agents in phases. Left out, it is enabled.
- `subagents` controls direct delegation, including the roster of listed agents. Left out, it is enabled.
- `advisor` names an advisor model that the agent consults mid-turn. Left out, it is disabled.

So a block that contains only the type gives you workflows and delegation, but no advisor. To switch off either of the first two, write `{"type": "disabled"}` for it. The type needs the `managed-agents-2026-04-01` beta header, which the SDK sets. Amazon Bedrock takes only the `coordinator` type and has no advisor models.